The 14-day limit on change reviews applies to a live Sign in with Claude app (beta): if Anthropic hasn't approved a change after 14 days, sign-in is restricted to the app's test users. Submitting a further change doesn't reset that count. The same restriction takes hold when Anthropic declines the change, and when the hostname of the app's homepage includes `claude` or `anthropic` or imitates either word.